**Q: What infrastructure did Claude Managed Agents save Notion from building?**

A: Notion product manager Eric Liu pointed to the layer that sits on top of the model. An infrastructure layer able to handle long-running tasks was "really essential," he told Anthropic, and he called the ability to keep running tasks, manage memory and produce high-quality outputs over time super critical. The best surprise, according to Liu, was that Notion didn't have to set any of this up. The skills and the different packages Notion needed were, in his account, very easy to spin up on Claude Managed Agents.